Fine-grained tool streaming reaches beyond the Claude API. The feature, which streams a tool's input without server-side buffering or JSON validation, is also provided by the Messages API for all models on these platforms:

- Microsoft Foundry
- Claude Models on Google Cloud (Google managed)
- Claude Models on Google Cloud (Anthropic managed)
- Claude Platform on AWS
- Amazon Bedrock (bedrock-runtime)
- Amazon Bedrock